**Q: I'm keeping a table of Claude features with their retention status and API path. What goes in the row for web fetch?**

The applicable endpoint is `/v1/messages` used with the `web_fetch` tool, meaning a Messages API request that lists web fetch in its `tools`. For that endpoint, record two statuses:

- **Zero data retention (ZDR):** eligible, with restrictions for Covered Models. `web_fetch_20260209` and later versions are not eligible for Legacy ZDR or EFS ZDR by default because they use dynamic filtering, which `"allowed_callers": ["direct"]` on the tool turns off.
- **HIPAA:** not eligible.

Add a note that fetched web content comes back in the API response, and that website publishers might retain request data, such as fetched URLs and request metadata, according to their own policies.